The roadmap-update skill in Anthropic's product-management plugin tells Claude to present roadmaps in a clear, scannable format, and it notes that tables work well for roadmap items. Status is to be shown with text labels, of which the skill's output format names five: **Done**, **On Track**, **At Risk**, **Blocked** and **Not Started**.